**`register(on)` and `$.command.register` in a Claude Code mod**

`register(on)` is the function that a Claude Code mod's entry module exports. Inside it, each call to `on` attaches a handler to an event. `$.command.register` adds a slash command from a `name` and a `description`, and this JavaScript example calls it in a `session.start` handler, which then returns `next(e)`:

```javascript
export function register(on) {
  on('session.start', async ($, e, next) => {
    await $.command.register({ name: 'gallery', description: 'Open the sample pane' })
    return next(e)
  })
}
```

The result is a `/gallery` command at the Claude Code prompt.